`only.tools` under `web_fetch.url_sources.server_tool_results` belongs to the `anthropic_beta_agent` resource in the Anthropic Terraform provider, which defines a Managed Agents agent. It names the tools whose results contribute URLs that may be fetched. The attribute is a list of 1 to 128 entries, each with a different name. Passing an empty list is rejected, so an agent that should take URLs from no tool's results uses the `none` option instead of an empty `only` list.

```terraform
# inside tools.agent_toolset_20260401.configs.web_fetch.url_sources
server_tool_results = {
  only = { tools = [{ name = "web_search" }] }
}
```